`Messages.Create`, awaited on an `AnthropicClient` in the Anthropic C# SDK, hands back the full Claude API response for a `MessageCreateParams` request. The response's `Content` property is a collection of blocks. Calling `TryPickText` on each block returns true for a text block and supplies it through an `out` variable whose `Text` property has the words:

```csharp
var message = await client.Messages.Create(parameters);

foreach (var block in message.Content)
{
    if (block.TryPickText(out var textBlock))
    {
        Console.WriteLine(textBlock.Text);
    }
}
```